Dependence on a customer-managed encryption key begins for an organization webhook endpoint (Claude API, beta) with the first value the key encrypts, whether that is the `name`, the `description`, or the signing secret. The key is the one on your default workspace, where endpoints are stored. From that point, whenever Anthropic can't use the key, deliveries to the endpoint fail. The failure isn't limited to some events: it covers every event type.